A ski resort's help desk suddenly gets the same complaint from every department: Claude can no longer look up lift status. Nothing was redeployed, but an administrator had just revoked an old-looking certificate authority (CA) on the resort's Claude Enterprise MCP tunnel, which runs on two hosts.

That action explains the outage. Once a CA is revoked, any install of the tunnel stack that still uses it fails its requests immediately. The failures continue until one of two things happens: an Owner (Owner or Primary Owner) adds the CA again, or the team replaces it.

The trap is common on Docker Compose, where an added host uses the server certificate and CA of the first host that was set up. Before anyone revokes under **Certificates**, print and record the CA fingerprint of every install, and leave each CA recorded for a remaining install or added host.